Removing a pending organization invite from the command line takes an invite ID and an API key. With those in the shell variables `INVITE_ID` and `ANTHROPIC_API_KEY`, one curl command to the Claude API does the work, authenticating through `Authorization: Bearer` followed by the key:

```bash
curl https://api.anthropic.com/v1/organizations/invites/$INVITE_ID \
    -X DELETE \
    -H 'anthropic-version: 2026-10-21' \
    -H "Authorization: Bearer $ANTHROPIC_API_KEY"
```

The operation behind this URL and method is the Delete Invite endpoint.